**Which stream carries MCP log messages**

Only one stream may carry a Model Context Protocol (MCP) server's log output for a request: the stream that delivers the response to the request that set the log level. Every other stream is off limits, and `subscriptions/listen` streams are explicitly excluded, so a client will not find logs from a conforming server there. This restriction in protocol version `2026-07-28` is what makes `notifications/message`, the log notification of the deprecated Logging feature, request-scoped.